`ComputerToolUseBlock` is a union type in the Claude Messages API reference (`/v1/messages`). It combines 17 tool-use block types, and each member stands for one action of the computer toolset. Members include `ComputerKeyToolUseBlock`, `ComputerHoldKeyToolUseBlock` and `ComputerTypeToolUseBlock`. The 17 actions are:

```
key, hold_key, type, cursor_position, mouse_move,
left_mouse_down, left_mouse_up, left_click, left_click_drag,
right_click, middle_click, double_click, triple_click,
scroll, wait, screenshot, zoom
```